Samuel is retiring one of several numbers that reach a utility's customer service line. He is choosing a function by name from a list of operations and sees two that look almost the same.

The names are misleading here, so the path is what to read. In the Zoom Phone API, per the Phone reference in the partner-built Zoom plugin in Anthropic's knowledge-work-plugins repository, a call queue's phone numbers have three operations:

```
POST   /phone/call_queues/{callQueueId}/phone_numbers                   assignPhoneToCallQueue
DELETE /phone/call_queues/{callQueueId}/phone_numbers                   unassignAPhoneNumCallQueue
DELETE /phone/call_queues/{callQueueId}/phone_numbers/{phoneNumberId}   unAssignPhoneNumCallQueue
```

POST assigns numbers to the queue. The operation ID `unassignAPhoneNumCallQueue` sounds singular, but it unassigns all phone numbers from the queue. To unassign a single number, Samuel needs `unAssignPhoneNumCallQueue`, with a capital A in "Assign", whose path ends in `{phoneNumberId}`.